**`None` handling around `accumulate_managed_agents_event`**

`accumulate_managed_agents_event`, the Python SDK helper for Claude Managed Agents (beta) previews, receives the previous snapshot, or `None` when there is none, plus a stream event. It folds `event_start` and `event_delta` events into an `agent.message` snapshot, which the buffered `agent.message` later replaces. For those two preview event types, Anthropic's example stores the result only when it is not `None`:

```python
snapshot = accumulate_managed_agents_event(None, event)
if snapshot is not None:
    previews[event.event.id] = snapshot
```

This snippet handles `event_start`, and `previews` is a dict keyed by event ID.